A wedding planning assistant condenses long chats in its own backend, and afterward it suggests a venue the couple rejected and misstates the guest count. The developer needs a checklist for what the condensed version must keep.

This is client-side compaction, where application code replaces history with a summary. Anthropic's instruction for Claude Fable 5.1 starts "Summarize the transcript inside `<summary></summary>` tags" and names six things to preserve:

1. Difficulties that arose and how they were handled or resolved.
2. Options raised, tried or set aside, with the reasons.
3. Requests, decisions, agreements, preferences, constraints and boundaries, stated exactly.
4. Where things currently stand.
5. Whatever is open, unresolved, promised or expected next.
6. Details hard to reconstruct, kept exactly: names, numbers, dates, exact wording, links or references.

The rejected venue falls under items two and three, and the guest count under item six.